**claude-automation-recommender: testing, CI, issue and docs signals**

The `claude-automation-recommender` skill, shipped in Anthropic's claude-code-setup plugin, has Claude look at a project's process tooling as part of its codebase analysis. Jest, pytest or Playwright configs inform testing hooks and subagents. CI/CD through GitHub Actions or CircleCI points to the GitHub MCP server. References to Linear or Jira point to an issue tracker MCP. Documentation patterns such as OpenAPI, JSDoc and docstrings inform documentation skills.